The example webhook handler in the QSS monitoring use case of the partner-built Zoom plugin for Claude is a JavaScript `app.post('/webhook', ...)` route for Zoom QSS (Quality of Service Subscription) events. It reads `event` and `payload` from `req.body`, keeps events that pass `event.startsWith('qss.')`, sends four metrics to a monitoring dashboard and answers with status 200.

```javascript
app.post('/webhook', (req, res) => {
  const { event, payload } = req.body;
  
  if (event.startsWith('qss.')) {
    // Process QSS data
    const { meeting_id, participant_id, metrics } = payload;
    
    // Send to your monitoring dashboard
    dashboard.ingest({
      meetingId: meeting_id,
      participantId: participant_id,
      bitrate: metrics.bitrate,
      latency: metrics.latency,
      jitter: metrics.jitter,
      packetLoss: metrics.packet_loss
    });
  }
  
  res.status(200).send();
});
```